The northern division of a car dealership group lent its admin key to an analyst at headquarters. Her report adds `organization_id` to each plugin listing to name a different organization, so she believes that the northern division is unaffected. Yet that division's own dashboard now gets throttled whenever her report runs.

The Plugins API for Claude Enterprise counts a read that passes `organization_id` against the limit of the organization in which the key was created. The value of the parameter does not move the count. Her requests therefore spend the northern division's 300 reads per minute, which all of its keys share. If a key has no organization of its own, such reads count against the parent organization's limit.

Knowing whose allowance she draws on, she slows the report and honours `retry-after` on each `429`.